A slide-deck builder for conference speakers has a "just brainstorm" mode in which the assistant should only talk. The developer empties the tool list when starting those sessions and never mentions skills in the request, yet each attempt is rejected with a 400.

The cause is a dependency in Claude Managed Agents: skills require the `read` tool. An `agent_with_overrides` request, which alters an agent's configuration for one session, cannot clear `tools` while the session's effective `skills` is non-empty. "Effective" covers skills inherited from the agent version as well as skills supplied in the override, and omitting the field means inheriting. Clearing both together resolves it (Python SDK):

```python
session = client.beta.sessions.create(
    agent={
        "type": "agent_with_overrides",
        "id": agent.id,
        "tools": [],
        "skills": [],
    },
    environment_id=environment_id,
)
```

If brainstorming still needs the skills, the session must keep its tools and cannot clear them.